How can an agent running on Claude Haiku 5.5 be told how much budget it has for its loop? Injected context awareness tags are not the answer on this model, since Claude Haiku 5.5, in a change from Claude Haiku 4.5, doesn't receive them. The budget has to be given explicitly by the developer, and the Claude Platform feature for that purpose is task budgets, which is in beta.